# Case study: a library catalog assistant in Java

A public library had a `Catalog` class that wrapped its book database, and it wanted Claude Opus 5.6 to answer patrons' questions. The developer chose the Anthropic Java SDK's tool runner, a beta helper that executes tools when Claude calls them.

She began with input classes and wrote neither tool names nor schemas:

```java
@JsonClassDescription("Find books by an author")
static class FindBooks {
    @JsonPropertyDescription("The author's full name")
    public String author;
}

@JsonClassDescription("Get opening hours for a branch")
static class BranchHours {
    @JsonPropertyDescription("Branch name")
    public String branch;
}
```

The SDK snake-cases class names, which gives `find_books` and `branch_hours`. The class annotation supplies the tool's `description`, and each field annotation describes one property. Both are Jackson annotations from `com.fasterxml.jackson.annotation`. The generated definitions include `"strict": true`, the marker for strict tool use, without any extra call.

Reaching the database needed no special wiring. She built the `Catalog` first, and both lambdas referred to it. Its two methods return strings.

```java
AnthropicClient client = AnthropicOkHttpClient.fromEnv();
Catalog catalog = new Catalog();

BetaRunnableTool findBooks = BetaRunnableTool.of(
    FindBooks.class,
    input -> BetaToolResultBlockParam.Content.ofString(
        catalog.byAuthor(input.author)));

BetaRunnableTool branchHours = BetaRunnableTool.of(
    BranchHours.class,
    input -> BetaToolResultBlockParam.Content.ofString(
        catalog.hoursFor(input.branch)));

BetaToolRunner runner = client.beta()
    .messages()
    .toolRunner(MessageCreateParams.builder()
        .model(Model.CLAUDE_OPUS_5_6)
        .maxTokens(1024)
        .addUserMessage("When does the Riverside branch open?")
        .addTool(findBooks)
        .addTool(branchHours)
        .build());
```

Each lambda receives the parsed input as an instance of its class. The builder belongs to the beta `MessageCreateParams` in `com.anthropic.models.beta.messages`, and the tools were attached one `.addTool(...)` at a time. The two helper types, `BetaRunnableTool` and `BetaToolRunner`, were imported from `com.anthropic.helpers`.